**Q: A teammate told me every call to the Claude Messages API has to name a Workspace in a header. Is that right?**

No. The `anthropic-workspace-id` header on `POST /v1/messages` is optional, and you only need it when your credential can act on more than one Workspace. In that case, the header selects the Workspace for the request, and its value is a Workspace ID:

```
anthropic-workspace-id: wrkspc_011CZkZaBF1tNoB5wlCeusgy
```

A credential that belongs to one specific Workspace may leave the header out. If you send it with such a credential anyway, the ID must match the Workspace that the credential belongs to.